**Q: I keep mixing up "allowed tools" and the `tools` array in the Claude Agent SDK. Which one pre-approves my own tool, and which one hides a built-in I don't want?**

Allowed tools handle pre-approval. Add your custom tool to that list, `allowedTools` in TypeScript or `allowed_tools` in Python, using its fully qualified name in the form `mcp__{server_name}__{tool_name}`. For a `get_temperature` tool on a server registered under the key `weather`, the entry is `mcp__weather__get_temperature`.

The `tools` array does the other job. To take a built-in tool out of Claude's context, pass a `tools` array that lists only the built-ins you want to keep, and omit the unwanted one.